**`claude-lock.json` appeared in my repo. Gitignore it?**

*It showed up after my first `ant apply`. Looks generated, so I was about to ignore it.*

Commit it. When Anthropic's `ant` CLI runs `ant apply` on your Managed Agents files, it prints a plan, creates or updates whatever differs, and records the ID of each resource in `claude-lock.json`. The next run reads that file so it can update the same agents, environments and other resources instead of creating duplicates.

The first run writes the file in the directory where you ran the command, so run `ant apply` from the repository root. Once the lock file exists, `ant apply` with no arguments reconciles every file it tracks.